The `x-request-id` header is where the Claude API request ID appears when a call goes through Anthropic's OpenAI SDK compatibility layer. The layer fully supports this header and uses it in place of `request-id`. Code that already reads `x-request-id` from OpenAI responses can keep that header name after its official OpenAI SDK client is pointed at `https://api.anthropic.com/v1/`.